A senior engineer at a bakery chain likes to read a colleague's plugin files before the shops start using a new recipe-scaling version. Her script first looks the version up, treats success as a green light, and then fetches the files. This morning the lookup worked and the fetch returned `400`.

These are two different Plugins API calls:

```
GET /v1/organizations/plugins/{plugin_id}/versions/{version}
GET /v1/organizations/plugins/{plugin_id}/versions/{version}/content
```

The chain's Claude Enterprise organization uses a customer-managed encryption key, and a version's files are encrypted with it. While the key is unavailable, the archive download in the second call returns `400` with `cmek_key_disabled` or `cmek_key_network_blocked`. The first call normally still succeeds, with `display_name`, `description`, `manifest_version`, `release_notes`, and `components` as `null`. A successful lookup therefore does not prove that the files can be downloaded. Her review has to wait until the key is restored.